**macOS host preparation for Managed Agents memory, in four steps**

macOS host preparation for memory stores in Claude Managed Agents self-hosted sandboxes (beta) runs in this order and needs administrator rights:

1. Create `/System/Volumes/Data/mnt/memory` with the worker's user as owner.
2. Add an `mnt` line to `/etc/synthetic.conf`, after checking what the file already contains.
3. Run `apfs.util` with `-t` to create the `/mnt` link.
4. Check the result with `ls -ld /mnt /mnt/memory`.

Start the worker after the check passes. Anthropic has tested this setup on macOS 26.7.1 with the `ant` CLI worker.